**Questions from an MCP server owner about agent tokens in self-hosted Claude Managed Agents**

An agent token is a signed token that a self-hosted Claude Managed Agents server issues once its agent identity feature is configured. These answers are for the team that runs a receiving service.

**How does our service become eligible for tokens?**
The operator adds it to `agent_identity.direct.audiences` in the server's YAML settings file. An entry pairs an `audience` URL with `urls`, a list of URL prefixes for your MCP servers. No environment variable can set this list.

**Where do we find the public keys?**
The issuer's discovery document names the key set URL. By default that is `<issuer>/.well-known/jwks.json`. An operator who hosts the keys elsewhere sets `agent_identity.jwks_uri` and hands the same value to `export-issuer`. After any key change, the operator must refresh the key set at all URLs that serve it.

**How long does a token last?**
With the default `agent_identity.token_lifetime` of `5m`, `exp` falls five minutes after `iat`. The ceiling is `15m`, and the floor is one minute more than `limits.mcp_call_timeout`. If that timeout were `6m`, for example, the lifetime would have to lie between `7m` and `15m`. A token that has been sent remains valid up to its `exp`.

**Can we tell which caller is behind a tool call?**
While `agent_identity.actor.enabled` keeps its default of `true`, the token of a tool call includes `actor_sub`, the subject of whoever created the session, and `actor_iss`, the `issuer_url` of the `auth.issuers` entry used at sign-in. The claims are omitted for an issuer whose `subject_claim` is something other than `sub` or `oid` while its `stable_subject` is `false`.

**May we treat those claims as consent?**
No. Neither one indicates that the caller approved the call.